**Our team sits in Sydney. Will the Claude Code Analytics API treat the date I pass as our local day?**

It won't. The `starting_at` parameter is a UTC date, so `2025-09-08` selects that UTC day rather than your office's calendar day. The parameter is a required string in YYYY-MM-DD form, and each call to `/v1/organizations/usage_report/claude_code` reports on that one day only.

```bash
curl "https://api.anthropic.com/v1/organizations/usage_report/claude_code?starting_at=2025-09-08" \
  -H "anthropic-version: 2026-10-21" \
  -H "x-api-key: $ANTHROPIC_ADMIN_KEY"
```

The format changes on the way back. Each record's `date` field is a full RFC 3339 UTC timestamp, such as `2025-09-08T00:00:00Z`, not the short string you sent. `$ANTHROPIC_ADMIN_KEY` here is a Console Admin API key; keys scoped to a single workspace don't work with this endpoint.